**Listing Cowork sessions that run in Anthropic-managed cloud environments**

Cowork sessions running in cloud environments managed by Anthropic can be listed through Anthropic's Compliance API, across the organizations that the key may read. The API's term for these is remote sessions, and that word appears in the path. The endpoint, List remote sessions, is part of the Apps group and is called like this:

```
GET /v1/compliance/apps/sessions/remote
```